**`NewBetaToolFromJSONSchema` takes no schema argument**

`toolrunner.NewBetaToolFromJSONSchema` has "JSONSchema" in its name, yet the caller never supplies one. In the Anthropic Go SDK (beta tool runner), its three arguments are the tool's name, the tool's description and a handler function. The schema is generated from the struct tags on the handler's input type.

```go
type GetWeatherInput struct {
    City string `json:"city" jsonschema:"required,description=The city name"`
}

weatherTool, err := toolrunner.NewBetaToolFromJSONSchema(
    "get_weather",
    "Get current weather for a city",
    getWeather,
)
```

In this example `getWeather` is a handler whose input parameter has type `GetWeatherInput`.